Consider a team switching from an old container template to a new one in Claude Managed Agents (beta) while several long jobs are still in progress on the old one. The team wants those jobs to keep going and wants no further session to pick the old template. Archiving the old environment gives that outcome: existing sessions carry on, and new ones are unable to reference it. The step is irreversible.